**IAM Identity Center permission set: who needs one**

An IAM Identity Center permission set with an inline policy allowing Amazon Bedrock inference is required by two authentication approaches in Claude Desktop on 3P: the named profile and in-app AWS sign-in. Both rely on IAM Identity Center to issue per-user AWS credentials. The administrator assigns the permission set to the AWS account that hosts Amazon Bedrock and adds the users or groups who should have access. Deployments using a bearer token or identity provider sign-in skip creating it.